**My build passed but printed a huge log. Does Claude see all of it?**

*Curious how Claude Code copes with really long successful output.*

It sees part of it directly and can reach more. For a valid result, such as a Bash command that exits 0, Claude Code passes roughly 30,000 characters inline by default. Longer output is saved to a file in the session directory, and Claude receives that file's path plus a preview. In a local session the preview runs up to 2,000 characters. Claude can then read or search the file for whatever it needs. The saved file is truncated past 64 MiB, so extremely large output isn't kept in full.